**Q: Read-only assistant on the MCP connector. How do I block the dangerous tools and keep the rest?**

Use a denylist. The MCP connector (beta, Messages API) enables all tools from a remote Model Context Protocol server by default, so you only name the unwanted ones. Put them under `configs`, the per-tool overrides in the server's `mcp_toolset` entry in `tools`, with `enabled` set to `false`:

```json
{
  "type": "mcp_toolset",
  "mcp_server_name": "google-calendar-mcp",
  "configs": {
    "delete_all_events": {
      "enabled": false
    },
    "share_calendar_publicly": {
      "enabled": false
    }
  }
}
```

No `default_config` is required, since `enabled` defaults to `true`. Denylisting write or destructive tools is the recommended approach for read-only assistants. It is also recommended when you want a human confirmation step before state changes.